Creating a matter in Anthropic's commercial-legal plugin (claude-for-legal repository) is not meant to make it the active one automatically; Claude is instructed to ask the user whether to switch, offering this command:

```
/commercial-legal:matter-workspace switch <slug>
```

By then three files should exist: a template-based `matter.md`, a `history.md` containing just one "Opened" entry, and a blank `notes.md`. These post-intake steps finish the `new <slug>` subcommand of the `matter-workspace` skill.